A furniture retailer wants to estimate the bill for generating product descriptions with Claude Fable 5. Each request repeats a long style guide, and none of the descriptions are needed right away.

Claude Fable 5's base prices are $10 per million input tokens (MTok) and $50 per million output tokens. Because the job can wait, the Batch API fits: it takes 50% off both input and output, which makes them $5 and $25 per MTok.

The repeated style guide is a case for prompt caching, which has separate prices on Claude Fable 5 for writing content to the cache and reading it back. A 5-minute cache write costs $12.50 / MTok, a 1-hour cache write costs $20 / MTok, and a cache read costs $1 / MTok. The $1 read price belongs to Claude Fable 5, and cache read prices differ by model.